**Two extra steps for a non-default workspace**

Creating an MCP tunnel with programmatic access anywhere but the organization's default workspace adds two tasks. First, the federation rule's service account must become a member of that workspace, since membership is what the Tunnels API authorizes against. Second, the deployment must receive the workspace ID. A Docker Compose deployment takes it as `ANTHROPIC_WORKSPACE_ID`, and a Helm deployment takes it as `api.wif.workspaceId`. MCP tunnels on Claude Platform are in research preview.